**How Harmonic describes itself**

Harmonic's entry in the Claude marketplace calls Harmonic "an AI-powered research agent built into your workflow." It also claims three benefits for users, saying that they can discover startups earlier, research them faster and act with confidence. These statements are the listing's own description of the product, and the page offers no measurements alongside them.